Three settings on a Terraform-managed agent credential vault can be omitted: extra values for the `anthropic-beta` header, the guard against destroying or replacing the vault, and arbitrary key-value data. They correspond to `betas` (List of String), `deletion_protection` (Boolean) and `metadata` (Map of String). Together they make up the optional arguments of `anthropic_beta_vault` in the Anthropic Terraform provider, which is in public beta.